**Telling Enterprise, Team and Console organizations apart**

A Claude Console organization shows up in the Compliance API's organization list labeled `claude_platform`. The claude.ai organizations are labeled by plan: one on the Team plan carries `claude_team`, and one on the Enterprise plan carries `claude_enterprise`. The label lives in the `organization_type` field of each object that the Claude API's `GET /v1/compliance/organizations` endpoint returns. Organizations outside those three kinds get null there, and a value that the client doesn't recognize should be handled like null.